The codebase-navigator agent in the Glean plugin for Claude navigates internal code repositories, and it does this via Glean code search. It has three aims: to find implementations, to understand patterns, and to trace dependencies across systems. It is one of the six agents that the plugin includes.